At least 3-5 similar trials is the minimum that Claude's research should turn up for any intervention under Anthropic's clinical-trial-protocol skill. The same checklist asks whether the study designs suit the intervention type, whether the primary endpoint recommendations are clear and whether sample size considerations are given. It also tests for FDA guidance relevant to the intervention or indication, realistic duration recommendations and sufficiently specific population criteria. These items form the "All Interventions" quality checks of the skill's research step, found in the anthropics/healthcare GitHub repository.